`@anthropic-ai/claude-code` is the npm package for Claude Code, Anthropic's agentic coding tool. It is installed globally with this command:

```bash
npm install -g @anthropic-ai/claude-code
```

Installation via npm is deprecated. The README of the anthropics/claude-code repository tells users to choose one of the recommended methods instead, which are the curl install script on macOS and Linux and the PowerShell install script on Windows. A badge in the same README lists Node.js 18+.